**Reusing a downscaling function to find an upscale size**

A small crop already fits Claude's image limits, so `resized_size()`, which computes the size Claude scales an image to, would hand its dimensions back unchanged. To get the largest allowed size instead, the Claude Cookbook's Python zoom tool first exaggerates the crop's dimensions with `resized_size(width * 10_000, height * 10_000)` and lets the search come back down while keeping the aspect ratio. With high-resolution-tier limits of 2576 pixels and 4784 visual tokens, a 1325x233 crop was magnified to 2576x453. The wrapper for this trick is named `zoom_size()`.

```python
zoomed = cropped.resize(zoom_size(cropped.width, cropped.height), PILImage.Resampling.LANCZOS)
```